A data engineer is copying many kinds of CRM records into a warehouse. He wants one shared set of columns for identity, authorship, change time and deletion, and he would like to avoid checking every record type by hand.

Salesforce gives him that set. The salesforce-api skill reference in Anthropic's claude-tag-plugins repository states that every sObject, meaning every Salesforce record type, has seven fields: `Id`, `CreatedDate`, `CreatedById`, `LastModifiedDate`, `LastModifiedById`, `SystemModstamp` and `IsDeleted`. The same field list therefore works whichever object follows `FROM` in SOQL, the Salesforce query language:

```
SELECT Id, CreatedDate, CreatedById, LastModifiedDate,
       LastModifiedById, SystemModstamp, IsDeleted
FROM Account
```

One detail matters for the deletion column. `GET /queryAll` behaves like `GET /query` but also includes soft-deleted (`IsDeleted=true`) and archived records, so that is the endpoint to use when he needs those rows.